"Email, SMS, iMessage, and WhatsApp for AI agents" is the tagline of a plugin that a Claude user can find when looking for a way to give an assistant messaging channels. That plugin is Inkbox, and its page in the Claude marketplace is at claude.com/marketplace/plugins/inkbox, where it can be added to Claude.